The uptime chart for a bedtime-story app shows only successful HTTP responses from the Claude API, yet parents report stories that stop halfway through a sentence. The developer expected either an error status or an automatic second attempt and sees neither.

The app streams its responses, receiving text piece by piece as it is generated. By the time a stream starts, the Claude API has already returned HTTP 200. An error that occurs after that point is therefore sent as an error event inside the stream, and the SDK doesn't retry the request.

A chart built on HTTP statuses can't show these failures, so the app has to catch them around the code that reads the stream. In the latest Python SDK, an error event arrives as `anthropic.APIStatusError`, and its `type` attribute holds the `error.type`, such as `overloaded_error`. The app decides what happens next.